**Decision guide: does NVIDIA Skills match the task?**

A few questions help to check a task against NVIDIA Skills, a plugin that NVIDIA makes and that appears in the Claude marketplace.

*Is the task a vehicle-routing problem?* If so, it falls in the area where the plugin begins. According to its marketplace listing, NVIDIA Skills starts with cuOpt vehicle-routing optimization.

*Which kind of routing problem is it?* The listing names three. Planning routes for several vehicles across many stops is a VRP, or vehicle routing problem. Ordering the stops of one tour is a TSP, or traveling salesman problem. Moving goods from collection points to drop-off points is a PDP, or pickup and delivery problem. All three are within the plugin's stated cuOpt coverage.

*Which interface will the work use?* The plugin handles these routing problems via the cuOpt Python API, which is the interface that the listing specifies.

*Is the task some other kind of accelerated computing?* The plugin is described in general terms as a set of NVIDIA agent skills for accelerated-computing workflows. However, cuOpt routing is the one area that the listing identifies by name, so the listing alone does not confirm coverage of other workloads.

*Where can the plugin be found?* Its page is claude.com/marketplace/plugins/nvidia-skills, where the maker is given as NVIDIA.